One Claude Code model alias used to follow Fable: before v2.1.321 it selected the model that `fable` resolved to, in places where Fable was available. Version 2.1.321 moved it to track Opus, so that it resolved to exactly the model `opus` did. Anyone who wants Fable on a newer version selects `fable` directly. The alias that changed was `best`.